**Q: Do I have to type a slash command to get an alternative-investments brief out of Claude for Financial Advisors, or will plain English work?**

Either works. The alts-brief skill triggers on the command "/alts-brief", and also on ordinary phrases such as "alts brief", "prep the [client]'s alts review", "what's going on with [client]'s PE/private investments" or "how's [client] doing on their alts", where [client] stands for the name you supply. Those phrasings are not the only way in. The skill's trigger also covers any request to review a household's alternative investment positions before a meeting, however the advisor words it.